Two teams at a bike-share operator describe the same incident-report shape to Claude, including a cap on the length of the notes field. One team's SDK accepts it without complaint. The other team, working in Java, sees the schema refused before any request leaves the machine.

Both use structured outputs, which have Claude return JSON that follows a schema, but the SDKs treat unsupported features differently. Most Claude SDK helpers transform the schema: they remove constraints such as `maxLength` and add them to the field's description. The Claude Java SDK doesn't transform schemas. Its local schema validation, which `outputConfig(Class<T>)` performs on the schema derived from your class, rejects unsupported constraints.

The Java team should not expect automatic cleanup. Its schema needs to stay within the subset of JSON Schema that structured outputs support, which means leaving that constraint out.